Before her first test of a partner's login-protected MCP server, Odile blocks out an hour. She assumes that she must obtain a token by hand and wire it into her testing tool before she can even attempt a connection.

With the MCP Inspector, no authorization setup is needed in advance for a protected HTTP server. Odile connects as she would to any HTTP server, where the transport value `http` means Streamable HTTP:

```bash
mcp-inspector --server-url https://api.example.com/mcp --transport http
```

The server's own response sets the process going. When the protected server answers with status `401`, the Inspector runs the OAuth flow and then retries the connection. A `401` on the first attempt is therefore the trigger for authorization, and Odile has nothing to configure beforehand.